**Q: My calendar mixes social posts and emails. How does the social-content-engine workflow keep the two apart?**

The social-content-engine skill in Anthropic's small-business plugin sorts them with a Path column in the calendar built at Step 2, which tags each row as Canva (social) or Text-only (no Canva). Step 6 generates Canva designs only for the social rows and never passes email rows to any Canva endpoint. At Step 8, Claude drafts the social captions plus full plain-text emails with subject, preheader and body. Step 9 stages the social posts and surfaces the emails inline so you can copy them into your email tool. With 6 social rows and 2 email rows, that means exactly 6 Canva designs, 6 captions and 2 text emails.